A platform engineer removes a tool for all staff through an organization hook, yet on the first turn of one colleague's Claude Code session the tool is still there. That colleague runs a slow, crash-prone plugin.

The sec-default mod, which keeps the organization's removals at `tool.list` (the event that sets the tool pool), runs outside the worker. A person's hook that crashes the worker or overruns its budget is skipped, and sec-default still answers.

Such a hook can delay that answer, though. A turn waits 10 seconds for a raise of the event and then goes on with the answer that stood. Before the first answer lands, an organization's removals through sec-default do not stand on that turn. A person's plugin can cause this delay at each raise.